**Why does EFS setup send me to a CLI login when I already have an admin key?**

*I've got an Admin API key from the Claude Console and expected it to cover anything admin-related, our Google Cloud buckets included.*

That key can't save buckets or encryption keys for Enterprise Frontier Safeguards (EFS, in beta) on Google Cloud. The calls do use the Admin API, but they need an admin access token, which a platform gets by signing in through the `ant` CLI:

```bash
unset ANTHROPIC_API_KEY
ant auth login --profile admin --admin
export ANTHROPIC_AUTH_TOKEN=$(ant auth print-credentials \
  --profile admin --access-token)
```

The token doesn't last long. When a call comes back with a 401 error, run the `export` command again.